An engineer granted only `roles/claude.user` can send messages to Claude Models on Google Cloud (Anthropic managed), but that role doesn't open the Claude Console. One value needed for API calls is shown there, under **Settings > Workspaces**, so the engineer has to request it from a person who can open the Console. That value is the workspace ID, and it is recognizable by its first characters, `wrkspc_`.